**`create_json`, `SESSION_ID` and `--ref` in the self-hosted test script**

In Claude Code's example bash test for a self-hosted environment (public beta on Team and Enterprise plans), `create_json` holds the JSON line printed when the session is created, and `SESSION_ID` is extracted from it with `jq`:

```bash
create_json=$(claude -p "$TURN1" --environment "$CLAUDE_TEST_ENVIRONMENT_ID" \
  --ref "$TEST_REPO_REF" --output-format json < /dev/null)
SESSION_ID=$(jq -er '.session_id' <<<"$create_json")
```

`TURN1` is the first prompt and `CLAUDE_TEST_ENVIRONMENT_ID` is the test environment's `ccpool_...` ID. `--ref` pins the session's checkout to a named ref, and `TEST_REPO_REF` defaults to `main`. Both dispatch flags require Claude Code v2.1.224 or later.